**Two separate sign-ins when adding a Claude for Government connector**

How members authenticate to a connector's MCP server is decided by the **Authentication** setting on the Server step of the Claude for Government connector wizard. An administrator may meet a different sign-in request while the wizard probes the server for its list of tools. Whatever the administrator provides there serves that one browser probe and is not kept, and it stands apart from the members' method. This one-time request comes from tool discovery.